A security architect keeps a whiteboard list of ways people might abuse her company's two products, one at Defense Access and one at Specialized Access. She asks which needs a formal document.

Under the Anthropic Cyber Defender Program Requirements (version 1.0, effective November 16, 2026), the written threat model applies only to an Offensive Constrained Offering, one that makes a Program Model available at Red Team Access or Specialized Access. Her second product qualifies.

The threat model identifies reasonably foreseeable vectors for misusing a Program Model through the offering. These include compromise of credentials capable of invoking a Program Model, and use for other than cyber-defensive purposes. Each vector is mapped to preventive and detective controls, so a bare list of risks falls short. She must update the document at least annually and before any material change, and provide it to Anthropic with each submission.